**Hi, new to this. With Revvity Signals AI, can I talk to Claude about compounds and sequences too, or just experiments? I'm guessing it handles all of them.**

Your guess is correct. The Signals AI MCP Server, which sits behind the Revvity Signals AI listing in the Claude marketplace, enables natural-language interaction with five kinds of content: experiments, compounds, sequences, materials and scientific results. Compounds and sequences are both on that list. Natural-language interaction means you ask about these items in everyday wording, through a Claude.AI assistant connected to the Revvity Signals scientific intelligence platform.